A cycling-route startup has Claude clean up thousands of GPS traces by writing and running code. Claude tends to put the whole job into one cell, a single run of code, and the run hits a time limit partway through. The developer has been pasting a reminder about timing into the system prompt.

The code execution tool has a version for this. Supported from June 11, 2026, `code_execution_20260521` stated the 90-second per-cell execution time limit in the tool description itself, so that Claude could budget long-running cells. No beta header was required.

The developer sets the tool's `type` to `code_execution_20260521`. The version disclosed the limit; each cell still had 90 seconds. With that number in view, Claude has what it needs to plan the traces as several shorter cells.